Asking the user to run a skill, rather than replicating its workflow, is what Claude is instructed to do when it tries to invoke certain skills in Claude Code and is refused. The instruction is part of a refusal message improved in Claude Code 2.1.222, and it applies to skills that carry `disable-model-invocation`.